Programmatic tool calling has code that Claude runs in the code execution tool call the request's other tools. A model that accepts the code execution tool doesn't always allow this. With Claude Haiku 4.5, the Claude Models API gives `true` for `server_tools.code_execution.supported`, so the tool is accepted, yet `false` for `code_execution.supported`. The flag to check for calls from executed code to other tools is therefore the top-level `code_execution` capability, not the one nested under `server_tools`.